An organization that wants to list, read, write or remove Claude Code managed settings group by group has four operations for the job in the beta Claude API. They are list, get, set and delete, and all four sit under `/v1/organizations/claude_code/managed_settings/rbac_groups`. The API reference gathers them into one resource called RBAC Groups, where RBAC stands for role-based access control.